A warehouse-inventory agent on the Claude API now runs faster with four changes kept. The maintainer dislikes one of them, a prefetch that adds code, and asks how much it is really contributing.

A latency result lists what every kept change contributes, and the figure takes one of two forms. Where each change was measured alone against the current setup, the contribution is its own measured ratio. It is labeled as measured alone, because effects don't simply add once changes are combined. After a search across configurations, the contribution is how the result moves when that change alone is removed.

This team measured each change separately, so the prefetch appears with its own ratio and that label. Had they run a search, the entry would show the movement with only the prefetch taken out. No billed run is made just to fill in the report.